Most messages to a furniture retailer's support bot are simple, such as store hours or delivery windows, yet the developer sees a large share of output tokens going to reasoning. He wants Claude to deliberate less.

The effort level on the Claude API fits this. At a lower effort level, Claude thinks less often and for less time. Thinking tokens are billed as output tokens, so less thinking means a smaller bill.

Hard tasks can lose quality at lower effort, which matters for the occasional tangled refund dispute. He should compare levels on his own prompts: collect real easy and hard messages, run them at each effort level under consideration, judge the answers, and record `usage.output_tokens` and `usage.output_tokens_details.thinking_tokens` for each. The first is the billed total, and the second is the part spent thinking.